**Files API retention**

The Claude Files API (`/v1/files`) keeps each uploaded file until it is explicitly deleted or reaches its configured expiration. It is not eligible for zero data retention (ZDR) under either the Legacy arrangement or Enterprise Frontier Safeguards ZDR, which is in beta. It is also not eligible for HIPAA readiness, so an organization with HIPAA readiness enabled shouldn't send protected health information through it.